**My agent declares two MCP servers, and the credentials for them ended up in separate vaults. Is a Claude Managed Agents session limited to a single vault? I'm on Java.**

It isn't. A vault stores credentials for MCP server URLs, and a session can attach one vault or several to cover the URLs its agent declares. In the Anthropic Java SDK's beta Managed Agents API, the call that attaches one is `.addVaultId(...)` on the `SessionCreateParams` builder, given the vault's ID. In this example `githubVault` and `slackVault` are vaults you created earlier:

```java
var session = client.beta().sessions().create(SessionCreateParams.builder()
    .agent(agent.id())
    .environmentId(environment.id())
    .asyncTools(BetaManagedAgentsSessionAsyncToolsEnabledParams.builder().build())
    .addVaultId(githubVault.id())
    .addVaultId(slackVault.id())
    .build());
```

The attachment happens on the session, and the agent definition itself stays free of credentials.